**Q: Say I sketch a data pipeline with Claude Fable 5.2 over lunch and then leave it to build the thing. Can the chatty part and the build part use different effort, and do I have to keep resending the change?**

A single workflow can mix levels. You might plan and iterate with Claude Fable 5.2 at `medium`, then raise effort for the long, unattended build.

If you switch with per-message effort (beta, `mid-conversation-output-config-2026-07-01` header), you make the change once. It holds until another change replaces it, and the prompt cache is kept. The level won't drop back by itself when you return to chatting, so send another change then. Where per-message effort isn't available, a new top-level `effort` value works but can invalidate cached messages.